**Q: For a sessionless MCP server for Claude, what goes in the HTTP route, and what happens with GET or DELETE?**

Claude's MCP server quickstart, written in JavaScript on the MCP TypeScript SDK, builds a fresh server and transport for every POST to `/mcp`. It registers a `close` listener that closes both, connects them, and hands over the request. Below, `app` comes from `createMcpExpressApp()`, and `buildServer()` returns an `McpServer` with its tool registered.

```js
app.post('/mcp', async (req, res) => {
  const server = buildServer();
  const transport = new StreamableHTTPServerTransport({ sessionIdGenerator: undefined });
  res.on('close', () => { transport.close(); server.close(); });
  await server.connect(transport);
  await transport.handleRequest(req, res, req.body);
});
const notAllowed = (req, res) => res.status(405).json({ jsonrpc: '2.0', error: { code: -32000, message: 'Method not allowed.' }, id: null });
app.get('/mcp', notAllowed);
app.delete('/mcp', notAllowed);
```

GET and DELETE requests receive HTTP 405 with JSON-RPC error code -32000 and the message "Method not allowed."